**Giving only some Claude Team members more capacity**

An organization in which a few power users need more capacity than everyone else does not have to put the whole team on one seat type. Claude Team plans let it give those people Premium seats, which carry higher usage limits, and keep other members on Standard seats. A mix such as 10 Premium and 30 Standard makes up the plan's total seat allocation, and people can be moved between types inside it.